**A memory store's mount path is a directory**

The mount path of a Claude Managed Agents memory store (public beta) points to a directory that contains files; it is not a single file. A memory store is the container of text files that an agent keeps across sessions. In the Claude Cookbook example of April 24, 2026, whose model setting defaults to `claude-sonnet-4-6`, the agent put its notes in `/mnt/memory/shopper-preferences/preferences.md` and, in a later session, listed the folder's contents:

```bash
ls /mnt/memory/shopper-preferences/
```